A market researcher profiling corporate card providers wants to know how far one of them had moved toward large customers and whether that shaped its technology choices. Anthropic's case study on Brex supplies two figures: at the time of the study, Brex had grown its enterprise revenue 80% in the past year and served over 200 public companies. The study links that growth to infrastructure. It says the AWS environment aligns with Brex's enterprise security requirements and calls this a key consideration given the growth. Brex runs Claude in Amazon Bedrock, within that AWS environment. In the profile, the researcher should describe the 80% as enterprise revenue growth over the year before the study, and attribute both numbers to it.